**Organization-specific controls on how teams use Claude**

Visibility, context, and policy controls tailored to one organization can be applied to its teams' use of Claude through an integration with the Claude Compliance API. The vendor behind this one is Mint Security, whose field is contextual runtime security for AI agents. For a Claude Enterprise organization, setup begins with the Primary Owner enabling the Compliance API under Organization settings > API, followed by creating an access key and connecting to Mint.